A logistics startup runs a shipment-tracking assistant for freight brokers, calling Claude through Microsoft Foundry. An engineer wants a record for each broker so that requests can be tied to it, but can't work out where to create those records or which credentials to use.

The records are user profiles, whose IDs attribute requests to end customers. On Microsoft Foundry, Amazon Bedrock, and Claude Models on Google Cloud (Google managed), they are created in an Anthropic organization on another platform, usually the Claude API. Which organizations work depends on the platform.

The startup therefore handles two sets of credentials. The Anthropic organization's credentials serve only to manage user profiles. The assistant's requests to Claude keep using the cloud platform's credentials, here those for Microsoft Foundry. The engineer leaves the authentication of those requests as it is.